The self-hosted runner got new default Opus and Sonnet models in Claude Code 2.1.354. Without access or quota, its sessions can fail, hang or switch model, so both `ANTHROPIC_DEFAULT_OPUS_MODEL` and `ANTHROPIC_DEFAULT_SONNET_MODEL` should be set. Those variables don't cover a session that is sent `claude-opus-5-6` by name. If the gateway lacks that model, add it, or put this in the runner's settings:

```
"fallbackModel": ["claude-opus-5-5"]
```